**The `responded` set in `run_gate_loop`**

`responded` is a set of event IDs kept by `run_gate_loop`, the Python function that drives a Claude Managed Agents session in the Claude Cookbook's MongoDB Atlas fraud-review example. For each ID in the idle event's `stop_reason.event_ids`, the function skips IDs already in the set. It also skips IDs missing from `pending`, its dict of received `agent.custom_tool_use` events. Each custom-tool call therefore gets exactly one result.

```python
for event_id in stop.event_ids or []:
    if event_id in responded:
        continue
    call = pending.get(event_id)
    if call is None:
        continue
```